A security vendor builds an alert-triage tool that calls Claude through Amazon Bedrock. The developer is already adopting Anthropic's enterprise safeguards, and a colleague suggests also joining Anthropic's cyber program. His project plan has a single line for it, copied from a friend's team that works on a different platform.

The program in question is the Cyber Verification Program. A team that wants to use it with Enterprise Frontier Safeguards (EFS) on Amazon Bedrock, which is in beta, should check what the program needs on that platform specifically. A plan borrowed from elsewhere doesn't replace that check.

He swaps the copied line for a task that comes before any use of the program: look up the Cyber Verification Program's requirements for Amazon Bedrock and compare them with the vendor's deployment. EFS itself is still accessed and set up through AWS rather than in the Claude Console.